**Linear webhook deliveries**

A Linear webhook delivery is an HTTP `POST` request that carries a JSON body. The `linear-api` skill in Anthropic's claude-tag-plugins repository gives the shape of that body as ten keys, starting with `action`, `type`, `actor` and `data`, and ending with `organizationId`, `webhookId` and `webhookTimestamp`. Between them come `updatedFrom`, `url` and `createdAt`.

```
{ action, type, actor, data, updatedFrom, url, createdAt, organizationId, webhookId, webhookTimestamp }
```